Puzzle solutions live in `acme/rooms` at an escape-room chain, and the developer has just dropped that repository from Claude's list. Minutes later, Claude quotes a file from it in Slack.

The removal went through Update Bundle Repositories in the Claude Tag API (beta, Claude Enterprise organizations only), which edits the repository lists of one Bundle, an object that grants Claude access. Such an update reaches running sessions, though not immediately. Beyond that delay, removing an entry or clearing a list can leave access in four ways:

1. A person also granted read-only access in claude.ai, so the repository moves to the read-only list.
2. Another of the session's Bundles grants write access.
3. A running session keeps what it already copied from the repository.
4. The Bundle holds access that its lists leave out, such as a personal account's repositories.

The developer checks each of the four in turn.